**If I have audit-xls review an entire workbook, do I get a quick overall verdict, or only the long list of findings?**

You get a one-line verdict first. For an audit at "model" scope, which covers the whole workbook, the audit-xls skill in Anthropic's anthropics/financial-services repository tells Claude to place a summary line above the findings table in this form:

> Model type: [DCF/LBO/3-stmt/...] — Overall: [Clean / Minor Issues / Major Issues] — [N] critical, [N] warnings, [N] info

It names the kind of model, such as a DCF, an LBO or a 3-statement model, gives one of three overall ratings, and counts the findings at each severity level. The skill asks for this line at model scope; its narrower scopes are "selection" and "sheet".